**How to set up Claude for Small Business in Claude Cowork**

Claude for Small Business is a plugin, and it runs in Claude Cowork. Anthropic's changelog gives the setup as four steps, in this order.

1. Install the Claude for Small Business plugin in Claude Cowork.
2. Run the onboarding command:

```
/smb-onboard
```

3. Connect the tools that the business uses.
4. Pick a task.

The third step relies on the plugin's integrations, which link Claude to tools that owners already work with. Anthropic announced 27 more of these for Claude for Small Business, among them Square, Stripe, Zapier, Shopify, Xero and Gusto.

Consider an owner whose business uses Shopify, Gusto and Square. All three are among the 27 added integrations, and they are the three tools shown as connected in the image that accompanies Anthropic's changelog entry. That owner installs the plugin in Claude Cowork, runs `/smb-onboard`, connects Shopify, Gusto and Square, and then chooses a task. An owner whose business uses Xero and Stripe follows the same four steps and connects those two tools at the third.

Anthropic's announcement of the 27 integrations also mentioned events. It said that partner webinars, along with free workshops held in 10 US cities, would run through the fall.